**`allowed_tools` is a whitelist, right? Anything I leave off the list is unavailable to my agent?**

No. The Claude Cookbook observability agent notebook (September 12, 2025) is explicit that in the Python Claude Agent SDK, the `allowed_tools` field of `ClaudeAgentOptions` only controls permission prompting. It does not decide which tools are available. To actually restrict tool usage, `disallowed_tools` is required.

The notebook therefore sets both fields for an agent that should work through the GitHub MCP (Model Context Protocol) server:

```python
allowed_tools=["mcp__github"],
disallowed_tools=["Bash", "Agent", "WebSearch", "WebFetch"],
```

The first line concerns permission prompts for the GitHub server's tools. The second line is the one that takes Bash, the subagent tool and the two web tools away from the agent.